**Two ways out when `claude update` itself is stuck**

When a directory at a scanned shell configuration path, such as `~/.bashrc` or `~/.zshrc`, freezes `claude doctor` and `claude update`, you have two remedies. One is to move that directory somewhere else so it no longer sits at the path. The other is to get onto a Claude Code release at or above v2.1.214. Because the built-in updater hangs on the earlier versions, the upgrade has to come from the install script, which on macOS and Linux you run like this:

```bash
curl -fsSL https://claude.ai/install.sh | bash
```